SigV4, the AWS request-signing scheme, is incompatible with a Claude Managed Agents `environment_variable` vault credential. Such a credential shows up in the sandbox as an opaque placeholder, and the real secret replaces it only at egress, after the request has left the sandbox. A SigV4 client computes its signature before that point, so the signature is derived from the placeholder and the service rejects the request. Any other client that computes a request signature from the secret fails the same way.